The Social Ads by OG plugin, offered in the Claude marketplace for TikTok, LinkedIn, Meta, Snapchat, Pinterest and Reddit advertising, names five areas of work in its listing. These are campaigns, budgets, rejected ads, pixels and paid social reports across platforms. The listing presents them as things a user handles in Claude on live ad accounts.